**Storing IMAP server UIDs in the email-agent demo**

An IMAP mail server identifies a message by its UID, and the email-agent demo in the anthropics/claude-agent-sdk-demos repository keeps that value next to each newly synced email. The place for it is the `imap_uid` column of the `emails` table. That column was added by a schema migration dated 2025-10-28, whose SQL file is named `add-imap-uid.sql`.